`Bash`, `PowerShell`, `Edit` and `NotebookEdit` are four Claude Code built-in tools that run commands or change files. `Bash` executes shell commands in your environment. `PowerShell` executes PowerShell commands natively, where that tool is available. `Edit` makes targeted edits to specific files, and `NotebookEdit` modifies the cells of Jupyter notebooks.